**Is it too early to start, and what will be lost?**

As long as `v1alpha1` still appears among a GKE cluster's Agent Sandbox API versions, it's too early for this repair of self-hosted Claude Managed Agents. You also need the `v1beta1` move's requirements in place, and a staging rehearsal is advisable where possible. Helm's history is the loss; network policies, volumes, and existing sandboxes carry over. Sessions go without new sandboxes for the whole duration. Those are the terms of reinstalling the sandbox chart.